# Decision Record: How Alter Domus Chose Its AI Platform

**Organization.** Alter Domus, an administrator of private markets funds, as described in Anthropic's customer case study.

**Goal.** The company wanted Claude to process more of its documentation so that its experts could give more of the day to clients.

**Decision 1: many tools or one platform.** The technology organization, led by Chief Technology Officer Demetry Zilberg, settled this question early. It did not let each team stand up its own AI tools. It chose a single platform that every product sits on, with one set of guardrails, one place where every AI call is governed, and one library of what has been built.

**Decision 2: what to build on.** Two criteria mattered:

1. How accurately the model read the dense, varied financial documents that the business handles.
2. Whether it could run on infrastructure that the company already trusted.

The case study reports that Claude, running on Amazon Bedrock, met both. Alter Domus already ran on AWS, so building there kept every document and every query inside the environment that its security and compliance controls already covered. Governance and data protection were designed in from the start and not added later.

**Result.** The company's AI platform is built on Claude and runs on Amazon Bedrock, and AWS is the partner.

**How the company explained it.** Wilson Tsai, Head of Data & AI Engineering at Alter Domus, said: "We didn't want ten teams building ten different ways to ask an AI a question. Claude gave us one platform we could govern properly and still get out of people's way fast enough that they'd actually use it."